The Optilogic integration for Claude has four tools that concern accounts and teams. One of them, `get_account`, relates to the account. The remaining three relate to teams and are named `list_teams`, `list_team_members` and `switch_team`. They are part of the tool list shown on Optilogic's supply chain listing in the Claude Marketplace.